**Q:** We're pruning KMS keys in our AWS account. One is attached to a Claude Platform on AWS workspace we still use. Can I unhook it so the workspace falls back to the default encryption, then delete it?

**A:** No, leave that key in place. Once a customer-managed encryption key (CMEK) is attached to a workspace on Claude Platform on AWS, you can't remove it from the workspace, and you can't replace it with a different key. That rules out both falling back and moving the workspace onto another key. Deleting it anyway is the dangerous path: if the AWS KMS key is deleted, Anthropic can't recover the data it protects. Exclude any attached key from your cleanup list.